**Q: Checking my understanding: if the decider crashes, srt-proxy shuts down instead of letting traffic through, and my host process can detect that?**

Both parts are right. The decider is the separate process that decides every request for `srt-proxy`, the standalone proxy mode of Anthropic's Sandbox Runtime. When it dies, pending requests get 503 and the proxy exits, and no request is forwarded without a decider.

The embedding host, which started the proxy and runs the decider, notices through the proxy's exit. It also notices through its own end of the lifeline and decider streams. The lifeline is the pipe whose read end the host passes with `--lifeline-fd`, and the decider stream is passed with `--decider-fd` or with the `--decider-in` and `--decider-out` pair.